**Watching prompt cache reads and writes live in Claude Code**

To see, turn by turn, how much of a Claude Code request came from the prompt cache and how much was newly stored, write a statusline script that reads the `current_usage` object. Tokens reused from the cache cost less than standard input because they are billed at the model's cached token rate, and they appear as `cache_read_input_tokens`. Tokens stored on the current turn are charged at the cache write rate and appear as `cache_creation_input_tokens`. Every API response carries both numbers.